Thinking block invalidation occurs on Claude models with preserved thinking when a screenshot is removed from a computer use history. Every thinking block already in the history that comes later than the removed screenshot becomes invalid, and a Claude API request that still includes such blocks can get a 400 error. On-demand compaction (beta) is the preferred alternative. An application that cannot use it should prune several screenshots at a time and drop the invalid blocks as well. Claude carries on without that reasoning, which can cost more output tokens.